In Step 2, "Screen Against Criteria", the deal-screening skill from Anthropic's anthropics/financial-services repository uses a table whose columns are Criterion, Target, Actual and Pass/Fail. It has ten rows: revenue range, EBITDA range, EBITDA margin, growth profile, sector fit, geography, deal size / EV (enterprise value), valuation (x EBITDA), customer concentration and management continuity. The template leaves the targets blank because they come from the fund's own investment criteria, and Claude is told to ask the user for those criteria if they are not known.